# Worked example: moving a busy Claude Code session to the background

Priya is running a dynamic workflow in Claude Code and wants to move the session into agent view, the research preview screen that lists background sessions. She presses `←`.

**The dialog.** Claude Code asks `Background this session?`, which signals that in-flight background work would stop or be interrupted. The dialog tells her that three of the workflow's subagents are still running. Backgrounding anyway would stop all three, and they would begin again from the start once Claude relaunches the workflow in the background session. `/tasks` shows her everything that is running. She chooses `Stay`, waits for the subagents to finish, and backgrounds the session then.

**A notice in another session.** Later she attaches to a different row and reads that a background agent `was carried into this session and not resumed`. The notice names a background subagent that isn't running in that session. Claude has seen the notice too and replies without being prompted. Priya reads the reply, decides she still needs the subagent's work, and asks Claude for it.

**The exit message.** On leaving agent view she sees:

```text
Background sessions still running will stop in about a minute. Run 'claude agents' to keep them.
```

No supervisor, the service that runs background sessions, is active. She runs `claude agents` right away, a new supervisor starts, and her sessions keep running. Had she let the minute pass, they would have stopped with their saved conversations intact on disk, and attaching or replying would have restarted each from its saved conversation.